**Score went from 81% to 83%. Did we improve?**

*I tweaked a prompt in our Claude app and the eval's headline number moved up two points. My script prints only the average. Can I call it a win?*

The average alone can't settle that, because a two-point move could be signal or could be noise. An eval runner should print a summary line with the headline score and a confidence interval beside it, so that whoever reads the result can tell the two apart. Add the interval to your script's final output, produce the summary for both prompt versions, and judge the change with the intervals in view. This matters most when the eval is feeding a deploy decision such as shipping a rewritten prompt.